**Worked example: reading one event from the Claude Compliance API**

Starting point: an organization that has never used the Compliance API wants to see its newest activity record with cURL.

*Step 1: get access.* Setup has two parts, in order. The Compliance API is enabled for the organization first. After that, a credential is created: either a Compliance Access Key, which carries scoped permissions, or an Admin API key. Organizations on Claude Platform on AWS or Claude Models on Google Cloud (Anthropic managed) create neither key and use their platform's credentials and base URL.

*Step 2: check the scope.* The Activity Feed is the organization's list of `Activity` records. Both key types can retrieve, filter, and paginate it, provided the key holds `read:compliance_activities`.

*Step 3: send the request.*

```bash
curl --fail-with-body -sS \
  "https://api.anthropic.com/v1/compliance/activities?limit=1" \
  -H "x-api-key: $ANTHROPIC_COMPLIANCE_ACCESS_KEY" \
  -H "anthropic-version: 2026-10-21"
```

The `x-api-key` header carries the credential. The `anthropic-version` header belongs on every Compliance API request and has to name an available API version; `2026-10-21` is one.

*Step 4: read the result.* A successful JSON body has four fields: `data` (an array of `Activity` records), `has_more`, `first_id`, and `last_id`.

*Step 5: break it on purpose.* Repeat the call with a version value that is not an available version. The response is a 400 `invalid_request_error`. An empty value produces the same error, and both cases behave this way on all Compliance API endpoints, so a typo in the version string fails wherever it is sent.